**SDK spellings of the prefix mismatch setting, and the default it replaces**

`prefixMismatchBehavior` in the Java and PHP SDKs and `PrefixMismatchBehavior` in the C# and Go SDKs are spellings of the Claude API setting `prefix_mismatch_behavior`. It overrides a model's default result when a resent thinking block fails the prefix check, for example because `tools` changed after the block was produced. With the setting unset, that default is a 400 error on Claude Sonnet 5.6, Claude Opus 5.6, Claude Mythos 5.1, Claude Mythos 5.2, and Claude Fable 5.2, outside the Message Batches API. The setting requires the beta header `thinking-binding-controls-2026-08-01`.